An architecture studio's report builder, written in Python, has Claude assemble project summaries with Skills across several requests. To keep working files between requests, the developer copies a snippet from a project without Skills, which passes the sandbox ID as a plain string.

In a Claude API manual loop, the code execution container (the sandbox holding those files) is reused by sending the last `container.id` received on every later request. With Skills, `container` takes an object that holds both the ID and the skills list:

```python
response = client.messages.create(
    model="claude-opus-5-6", max_tokens=16000,
    messages=messages, tools=tools,
    container={"id": last_container_id, "skills": skills},
)
```

Here `skills` is the app's list of Skills. Keep the stored ID when a later response has no `container`. Without the ID, a turn resumed after `pause_turn` runs in a new container and loses files written before the pause.